**My agent works fine when I drive it from my app, but the scheduled run with MCP tools just sits there forever. What's it waiting for?**

Most likely a tool approval. When a Claude Managed Agents deployment (beta header `managed-agents-2026-04-01`) fires on its cron schedule, no client is attached to the new session. A tool call pauses for approval under `always_ask`, which is the default for MCP tools, or under `auto` when no determination is made. With nobody connected to answer, the run waits indefinitely.

Answer these calls from a handler for the `session.status_idled` webhook. If the deployment has `async_tools` enabled, that webhook might not fire for such a call, so also list the events of `running` sessions.